**Protection and clarity as the goals of policy review**

Giving users the highest level of protection and clarity was the purpose Anthropic named for reviewing its policies and terms. The company stated this aim while introducing the changes to its Consumer Terms of Service that took effect on April 15, 2024. The statement appeared at the start of a support article in the Claude Help Center called "Terms of Service Updates."